**Q: Since T. Rowe Price has an AI hub, I take it that hub owns all the Claude applications?**

That isn't the arrangement. At T. Rowe Price, each Claude application is owned by the business. T. Rowe Price Labs, the firm's enterprise AI and data innovation hub, is charged with evaluating and scaling AI across the firm. As described in the September 10, 2026 announcement with Anthropic, every application also meets two other conditions: it is governed by the firm's standards for responsible use, and it is built so that human judgment and accountability stay at the center of client outcomes.